"One diff per lever" is the rule for delivering changes in the Claude API cost-optimization workflow, `/claude-api cost-optimize`. A lever is a single technique for reducing spend, such as tool search with `defer_loading`, context editing, or a lower `effort` setting. Giving each its own diff means that any movement in cost per task or in pass rate can be traced to exactly one of them.